**Should I strip `cache_control` out before counting? And will the result reflect what's cached?**

*We build one payload for both calls, and I expected the count to change once the prefix was cached.*

You can leave the `cache_control` blocks in place, because the Claude token counting endpoint allows them in a request. They simply have no caching effect there. Token counting produces its estimate without running any caching logic, so the `input_tokens` value doesn't take the cache into account.

Prompt caching, which lowers cost and latency on repeated prompts by caching their prefixes, happens only when a message is actually created. Use the count to learn how large the input is, and expect caching to come into play on the real Messages API request.